What should a newsletter platform's Rust worker do when its agent asks to mail subscribers and the request is marked as refused, or carries no verdict at all? In Claude Managed Agents (beta), a call to a client-run tool arrives as `AgentCustomToolUse`, and its optional `evaluated_permission` field holds that verdict.

For `Deny`, the worker does nothing: it sends no result, because the server answers the call itself. When the value is absent or is something other than `Allow`, `Ask` or `Deny`, the worker must not run the tool. The Rust SDK loop returns an error at that point, and the session stays open:

```rust
// Permission = BetaManagedAgentsAgentEvaluatedPermission
match &call.evaluated_permission {
    Some(Permission::Allow) => { /* run the tool, send the result */ }
    Some(Permission::Ask) => { /* send a confirmation */ }
    Some(Permission::Deny) => {}
    other => {
        let problem = format!("Not running {}: its permission is {other:?}", call.id);
        return Err(anthropic::Error::other(problem));
    }
}
```